**Q: Two fields in my shipment schema can be missing from the text Claude reads: a free-text `note` and a `carrier` picked from a fixed list. Same null syntax for both? Using Claude Sonnet 5.6.**

They need different forms. In structured outputs on Claude Sonnet 5.6 and Claude Opus 5.6, OpenAPI's `nullable` returns a 400 because it isn't part of JSON Schema. A plain field takes a type list instead. A field that uses `enum`, `const` or `allOf` takes `anyOf` with `{"type": "null"}`:

```json
{
  "note": {"type": ["string", "null"]},
  "carrier": {
    "anyOf": [
      {"type": "string", "enum": ["post", "courier"]},
      {"type": "null"}
    ]
  }
}
```

Both go under `properties` of an object that sets `additionalProperties: false`.